Claude Academy's "Build financial models" use case lists three connections as required context: S&P Global, Daloopa and Box. The user enables them as connectors, which link Claude to outside platforms and are found in the connector library in Claude's settings. With all three enabled, Claude can access the user's financial research stack. Web Search, by contrast, is listed as optional context for this use case.